No struct tags are involved when a Go program declares a tool for Claude and runs the tool-use loop itself. The program writes each argument as a map entry, such as `"n": map[string]any{"type": "integer"}`, and adds a name and a description. In the Claude Go SDK, imported from `github.com/anthropics/anthropic-sdk-go/v2`, the struct that gathers these three parts is `anthropic.ToolParam`.

```go
squareTool := anthropic.ToolParam{
    Name:        "square",
    Description: anthropic.String("Square an integer"),
    InputSchema: anthropic.ToolInputSchemaParam{
        Properties: map[string]any{
            "n": map[string]any{"type": "integer"},
        },
    },
}
```